`type`, `value`, `org_limit` and `source` are the four fields of a limit in a workspace listing from Claude's Rate Limits API (Admin API). The `source` object says where the value came from. `{"type": "workspace"}` denotes an override stored on the workspace. `{"type": "organization"}` denotes an inherited value, returned with `include_inherited=true`, and its `value` equals its `org_limit`:

```json
{
  "type": "enqueued_batch_requests",
  "value": 500000,
  "org_limit": 500000,
  "source": { "type": "organization" }
}
```